**Shut down one session on a self-hosted Managed Agents worker**

*One session needs to end. How do I tell the worker that's handling it to shut that session down?*

Stop the session's work item. In self-hosted Claude Managed Agents (beta), `POST /v1/environments/{environment_id}/work/{work_id}/stop` asks the worker handling that specific session to shut it down. From the `ant` CLI, the command is `ant beta:environments:work stop`. In the Python SDK the work ID goes first and the environment ID is a keyword argument:

```python
import os

import anthropic

client = anthropic.Anthropic()

work = client.beta.environments.work.stop(
    os.environ["ANTHROPIC_WORK_ID"],
    environment_id=os.environ["ANTHROPIC_ENVIRONMENT_ID"],
)
print(work.state)
```

The call returns the work item, and `state` shows where it stands. Set `ANTHROPIC_WORK_ID` to the target item's ID yourself beforehand, since operations tooling doesn't receive it automatically.